**Connector calls, but zero distinct connectors**

*Claude Enterprise Analytics API, a November 2026 date: one Cowork user has connector calls yet zero distinct connectors. How?*

For dates before December 14, 2026, several numbers omit most connector use in Cowork cloud sessions, which run in Anthropic-managed environments. In user activity, that affects `distinct_connectors_used_count` in `cowork_metrics` and `chat_cowork_unified_metrics.sessions`, so calls alongside zero distinct connectors on one day is possible. In connector usage, it affects each connector's `distinct_user_count` and `unclassified_call_count`.

Those dates are not restated. If you run cloud sessions, these numbers can rise on December 14 without any change in use, while `read_call_count` and `write_call_count` can fall as some calls move to `unclassified_call_count`. Avoid comparing totals from either side of that date.